**Q: Our logs show a 400 with `claude_code_version_too_old`. I assumed that always means the model is too new for my client. Right?**

That's one of two cases. The Claude API returns a 400 with the error code `claude_code_version_too_old` whenever your Claude Code version is below a required minimum. The minimum can come from the model you selected, which needs a newer version, or it can be a version required for your whole organization.

Read the message text to learn which applies. The per-model form says your version `does not support this model` and names the version needed. The organization-wide form says a given version `or later is required for your organization`. Updating the Claude Code binary that sent the request is the fix for both.